**Why developers' rules add to managed rules by default in Claude Code**

Out of the box, Claude Code takes the permission rules in user, project and local settings and in `--settings` files and applies them alongside the managed ones. It does so whenever one particular Boolean is unset or `false`. To limit the rules from those files, an organization deploys the following in `managed-settings.json`:

```json
{
  "allowManagedPermissionRulesOnly": true
}
```

Managed settings are the only place for `allowManagedPermissionRulesOnly`; user, project and local files are outside its scope.